**After a config deploy, refreshes return `invalid_scope`. Have we burned those refresh tokens?**

No. In Claude Platform OAuth Linked billing (beta), a `4xx` on a refresh other than `invalid_grant` revokes nothing. Apart from a `429`, which you wait out, fix the cause and resend:

- `invalid_scope`: the request included a `scope` parameter, or `billing:attribution` is no longer on your app.
- `invalid_client`: your client assertion, the JWT that authenticates your app, failed.
- `unauthorized_client`: `error_description` usually names the cause, such as a missing default workspace or `offline_access` no longer on the app.
- Others, such as `invalid_request`: correct the request.

One `unauthorized_client` case differs: after the operator service account is changed or archived, resending can't help.